**Deriving one stream URL from the other**

An HTTP client that supports both session-wide and per-thread streaming in Claude Managed Agents (beta) cannot append one shared suffix to two base paths. After a session ID, the ending is `/events/stream`. After a thread ID, the ending is just `/stream`. Adding `/events/stream` behind a thread ID produces `/threads/{thread_id}/events/stream`, a route the API does not have. The correct per-thread form is `GET /v1/sessions/{session_id}/threads/{thread_id}/stream`.